A job queue drives a podcast-research assistant on Claude Fable 5.2. When a worker crashes, another worker picks up the saved conversation under a new job ID and a new session, then sends it again. The developer fears that the saved thinking blocks are tied to the old session and plans to strip them on every retry.

Stripping them is unnecessary. The Claude API's prefix check, which runs when thinking blocks go back to a model with preserved thinking such as Claude Fable 5.2, looks only at content. Sessions, IDs, and users aren't part of it. The same content in a new request passes, and so does a fork of the conversation.

The new worker has to send the same `system`, `tools`, and earlier messages, with each assistant turn exactly as the API returned it, including thinking blocks whose text is empty.